**Prefill, sampling parameters and replayed thinking on Claude Haiku 5.5**

Assistant message prefill can return a 400 error on Claude Haiku 5.5, which was released on October 7, 2026. The sampling parameters `temperature`, `top_p`, and `top_k` can each do the same. A further cause involves conversation history: if a request sends thinking blocks back after `system`, `tools`, or earlier turns have been changed, it can also fail with a 400 error. All of these are ways in which code written for Claude Haiku 4.5 can break after the move to Claude Haiku 5.5.